A summary of a long discussion can make a team look more aligned than it is, hiding the items nobody has ruled on yet. To make a Claude Cowork decision log entry show disagreement and list precisely what still needs someone's call, request those items explicitly. The suggested thread-to-decision prompt does so by asking Claude for what is "still open or contested".